`eager_input_streaming: true` is set on each user-defined tool that needs fine-grained streaming, and it takes the place of the `fine-grained-tool-streaming-2025-05-14` beta header. The swap matters when moving computer use to Claude Haiku 5.5 and its `computer_toolset_20260801` toolset, since a Messages API request that combines the header with a toolset entry returns a 400 error.